**I've never written up an invention before. If I use Lightbringer in Claude, do I have to figure out the format myself, and how do I know it's ready to hand in?**

You don't start from a blank page. The Lightbringer plugin for Claude lets you draft a new invention disclosure, meaning the written description of your invention, against the Lightbringer authoring template. When the draft exists, you can validate it against the schema, which is the defined structure that a disclosure is checked against. After that you have two options in the same chat: update the disclosure, or submit it for review. Drafting, validating, updating and submitting are all available once your Lightbringer organisation is connected to Claude.